**Q: I'd like to sanity-check veloVI against plain scVelo on the same data. Is there a simple way to see both velocity fields together?**

Step 6 of the veloVI reference in the scvi-tools skill (bio-research plugin, Anthropic's knowledge-work-plugins repository) does this. It runs standard scVelo, imported as `scv`, in `dynamical` mode, computes the velocity graph, and draws two streamline plots side by side on UMAP. The veloVI panel is selected by passing `vkey="veloVI_velocity"`, the layer of `adata` holding veloVI's velocities, whereas the scVelo panel passes no `vkey`.

```python
scv.tl.velocity(adata, mode="dynamical")
scv.tl.velocity_graph(adata)

fig, axes = plt.subplots(1, 2, figsize=(12, 5))

scv.pl.velocity_embedding_stream(
    adata, basis="umap", ax=axes[0],
    title="scVelo", show=False
)

scv.pl.velocity_embedding_stream(
    adata, basis="umap", vkey="veloVI_velocity",
    ax=axes[1], title="veloVI", show=False
)

plt.tight_layout()
```